**Where a Claude Code plugin's prefix and listing text come from**

In the command `/my-first-plugin:hello`, the part before the colon is the plugin's identifier, and each skill and agent from that plugin carries it. The value is mandatory, can't include spaces, and is set by `name` in the manifest, `plugin.json`. Separately, when users open `/plugin` in Claude Code they see a piece of text about the plugin, such as "A greeting plugin to learn the basics". That text comes from the manifest's `description` field.